Before building a larger integration, a freelance consultant wants one quick terminal test proving that he can see what is attached to a client's Claude project. He has a project ID and a key, and he needs to know which headers to send.

The Claude Compliance API's List project attachments endpoint lists an `anthropic-version` header and an optional `x-api-key` header. An example call sets the version to `2026-10-21` and sends the key as a bearer token in the `Authorization` header:

```bash
curl https://api.anthropic.com/v1/compliance/apps/projects/$PROJECT_ID/attachments \
    -H 'anthropic-version: 2026-10-21' \
    -H "Authorization: Bearer $ANTHROPIC_COMPLIANCE_API_KEY"
```

He sets `PROJECT_ID` to the project's ID and `ANTHROPIC_COMPLIANCE_API_KEY` to the key. A 200 response returns JSON with `data`, `has_more` and `next_page`.